A run that applies no 'finance' labels in Gmail can have several causes worth checking. The messages may fall outside the search time window, whose default is the last 7 days. They may lack any of the accounting keywords being matched. The Gmail API permissions may also need verifying. These are the checks for unlabeled mail in the Accounting Email Listener, the Python script in the email-agent demo of the anthropics/claude-agent-sdk-demos repository.